Someone who has never signed up can still start running AI usability tests from Claude, because sign-up and workspace creation both take place inline as part of an OAuth authorization flow. There is no need to hold an account beforehand. This is how onboarding works for TheySaid, a plugin listed in the Claude marketplace.